In a session with subagents, where does a given subagent's in-progress text show up? Claude Managed Agents (beta) delivers it on the thread stream belonging to that subagent. A client opts in there with the `event_deltas[]` query parameter, the same one used on the session-level stream at `GET /v1/sessions/{session_id}/events/stream`. Since previews are switched on per connection, the parameter has to be on the thread connection itself. That session thread stream is:

```text
GET /v1/sessions/{session_id}/threads/{thread_id}/stream
```